**One of our engineers signed in to our Claude org on a managed laptop and all the SSH settings from our MDM profile disappeared. Bug?**

That is how Claude Desktop behaves. A device with a managed profile or registry policy switches to the Enterprise Admin Console's configuration when its user signs in to an organization that uses the console and chooses that organization. From then on, these keys from the profile or its bootstrap server no longer apply: `sshHostAllowlist`, `sshConfigs`, `disableDesktopLocalSessions`, `sshTransport`, `sshClientPath`, and `sshHostSandboxUnavailable`. They drop out even when the console leaves them unset, so a blank console field doesn't fall back to your profile. If you permit the move, enter every SSH setting you depend on in the console as well.